`deleted_at` is populated on a chat in the Claude Compliance API once a user has deleted that chat in claude.ai. Such a chat does not return 404. It remains listed and can still be read, but its message content is absent. The related items usually do not survive: files attached to the chat, files generated by tools in it, and its artifacts are usually deleted together with it, so requests for their IDs can return 404 `not_found_error`.